A ski resort's trail-conditions chatbot gets evaluated by an in-house harness that writes one YAML file per day into dated folders. Its developer has begun a shell script that copies and renames everything to imitate `.claude/hillclimb/<flow>/`, the layout that the built-in hillclimb adapter reads.

Imitating the layout is unnecessary. In Claude Platform's hillclimb report tooling, an adapter is the code that reads a run directory and produces the state that the renderer turns into `report.html`. Data stored in another layout calls for a custom adapter, and that adapter has exactly one contract to honor:

```
adapter.load(path) -> dict
```

The function opens the YAML files however it likes and returns a dict matching the hillclimb state schema (v2), with at least `metrics`, `variants` and `examples`. That dict then goes directly to `render.render(state)`; `build-report.mjs` contains the one-liner for this call.